A deputy general counsel suspects her team gives large customers softer terms than the written standard allows, but nobody has checked. The commercial-legal plugin's cold-start-interview skill, in Anthropic's claude-for-legal GitHub repository, tells Claude to read the shared templates and signed agreements in four steps. Claude reads the templates first to extract starting positions for each playbook category. Next it reads the signed agreements for the actual signed terms. It then computes the delta, meaning where signed terms differ from the templates or stated positions; the skill says "The delta is the real playbook." Finally it looks for patterns by agreement type and counterparty size. The skill notes that teams often have different effective fallbacks for enterprise versus startup counterparties, or for vendor versus customer paper.